Rosa, a teacher who builds small classroom tools on Claude Pro, keeps declining the offer to continue with paid API credits whenever she reaches her limit in Claude Code. She worries about accepting by accident and would prefer never to see the prompt.

Claude Code stops showing the API credit option when it is signed in with plan credentials alone. In her terminal, Rosa runs:

```
claude logout
claude login
```

During the login she authenticates with only her Pro credentials; the same applies to Max or Ultra subscribers. She takes care not to add any Claude Console credentials along the way.

From then on, Claude Code draws only on her plan allocation, and reaching a limit no longer brings up a prompt to use API credits.